**Four assumptions to drop before running a self-hosted Managed Agents sandbox**

Claude Managed Agents (beta) accepts environments created with `config.type: "self_hosted"`. Anthropic keeps running the agent loop, while bash, file operations and code execute in your container. Four beliefs about this arrangement turn out to be wrong.

*"Anthropic confines the tools inside my container."* It cannot sandbox tool execution there, and it has no way to verify your image or the supply chain behind it. Container hardening and a least-privilege tool process are your work: run as non-root, use a read-only root filesystem and drop capabilities.

*"The sandbox starts with outbound traffic limited."* No default egress restriction exists. The container reaches whatever your VPC or firewall permits. Your firewall also does not cover `web_search` and `web_fetch`, which run on Anthropic's servers. Those tools answer to the agent toolset (`enabled`, `allowed_domains`, `blocked_domains`) and to the organization's web settings on the Console's Capabilities page.

*"If the key leaks, Anthropic can kill it right away."* `ANTHROPIC_ENVIRONMENT_KEY`, the `sk-ant-oat01-...` credential for one environment's work queue, cannot be fast-revoked by Anthropic. Hold it in a secrets manager and rotate it after any exposure.

*"A `read_only` memory store cannot be changed by the agent."* Memory stores are hosted by Anthropic, and the Python, TypeScript or Go SDK worker copies them under `/mnt/memory/`. The `read_only` setting prevents upload only. `bash` can still rewrite the local files, and later tool calls in that session read the rewritten version until the store next changes that memory. To keep even the local view intact, disable `bash` or mount the path read-only.